For the help center of an event-venue finder, a developer must answer one question: who pays when an answer is cut off? The finder has Claude run a web search and then write a shortlist, and it charges each event planner's Claude organization through linked billing, a Claude Platform OAuth beta feature.

When the Claude API cuts a reply with `linked_organization_billing_unavailable`, usually because the planner's credit ran out, no one pays for the reply that was cut, neither the planner nor the developer. There is one qualification. If the request had already finished a step, such as Claude's turn before a web search, the customer pays for that step.

A planner whose shortlist stopped midway can therefore still be charged for the earlier turn, so the help text shouldn't promise that an interrupted request costs nothing. A request refused before Claude starts a reply bills no one.